Claude Science results in Claude can open as text instead of in an interactive viewer, and file size is one cause to check. If the file is over 10 MB, the fix is to ask Claude for a smaller one. With genome data, for example, the user can request a file covering one region of the genome.